"Use your Microsoft account" is a button that the Claude for Microsoft 365 add-in can show above its connection form. It applies when an admin has set up Microsoft sign-in for Foundry or a gateway through the Enterprise Admin Console, which lets the add-in connect with the work account signed in to Office. The button appears when that sign-in is available but the add-in couldn't sign in or renew the token on its own. If the button is absent or fails to connect, the member types the token or key from their admin and selects "Continue".